A regional bus operator signs a contract directly with a timetable-writing platform and passes the platform's vetting. The developer handling the account holds off on approval, believing that the operator's name has to show up on Anthropic's roster first.

It may not have to. A platform on Claude Platform can mark a customer as eligible for Enterprise Frontier Safeguards (EFS) without Anthropic's eligibility list when three things are true: Anthropic approved the platform's eligibility criteria in writing, the customer meets those criteria, and the customer has a direct agreement with the platform.

The operator has the agreement and passed the vetting, so the open question is whether Anthropic approved those criteria in writing. If it did, the developer records the criteria, the date and the result, and marks the operator's user profile. A customer who doesn't meet the criteria is also checked against the list.